**What an always-on agent is**

William Hu's Claude Platform guide "Building always-on agents," published November 13, 2026, describes a class of agents that run indefinitely and have two defining traits. They are stateful, which means they manage context across sessions. They are also proactive, which means they take actions without direct supervision.

Inside, these agents use the same core loop as any other agent. What sets them apart is the architecture around that loop, which is assembled from primitives that govern three things: when the agent wakes up, what carries over from one run to the next, and how its work reaches the user. The guide names five such primitives:

1. an event inbox
2. timers
3. memory
4. permissions
5. an outbox

The name of the category describes only what the user experiences. An always-on agent is not actually "always on." It alternates between brief periods of work and long stretches asleep, and no tokens are spent while it sleeps. This cycle repeats indefinitely.

Two terms describe the working part of the cycle. A *run* is a single period of work: the agent receives an event, completes its task, and saves information about what happened. A *session* is the transcript of messages and tool calls, and each run works inside one. When the run ends, the agent returns to sleep until the next event arrives.